**Q: Our organization uses customer-managed encryption keys, and Claude Code goes through our gateway. Is there a telemetry setting I'm supposed to configure for that combination?**

Yes. When both conditions hold, meaning customer-managed encryption keys are in use and Claude Code is routed through a gateway, those sessions need the `DISABLE_TELEMETRY` variable set. Routing through an LLM gateway doesn't stop telemetry on its own, since sessions using the Anthropic API send it by default. You can set the variable centrally in the `env` block of managed settings, the policy your organization deploys to developers:

```json
{
  "env": {
    "DISABLE_TELEMETRY": "1"
  }
}
```

Some sessions skip server-managed settings, so include MDM or a managed settings file in your delivery.